# How status and rating describe a security control

The Security posture endpoint of Anthropic's Compliance API, `GET /v1/compliance/organizations/{organization_id}/security_posture`, returns an entry for most of an organization's security controls. Two fields in each entry describe the outcome. The `rating` is the result, and it takes one of four known values: `passed`, `failed`, `not_attested` or `descriptive`. The `status` is the reason behind the result, and every status leads to exactly one rating.

An automatic control is one that a check evaluates by comparing the current value with a recommended value. Four of its statuses are rated `passed`:

- `passed`: the current value meets the recommendation.
- `matches_profile`: the current value equals the recommendation.
- `exceeds_baseline`: the current value is stricter than the recommendation.
- `failed_check_accepted_risk`: the check fails, but an attestation that accepts the risk is in effect.

Two statuses carry the `failed` rating. The status `review` belongs to automatic controls and means that the current value is looser than recommended. The status `failed` can appear on automatic or manual controls. It means either that the value does not meet the recommendation, or that an attestation which the response leaves out produces this result.

The `descriptive` rating covers three statuses. The status `descriptive` marks an information-only control, which is reported without being rated and whose attestation is never shown. The status `not_applicable` means that the control does not apply to the organization. The status `not_evaluated` means that the setting could not be read, or that another setting which decides whether the control applies could not be read. The last two can occur on any kind of control.

Both lists can grow. A client that meets an unfamiliar `status` counts the control by its `rating`, and it reads an unfamiliar `rating` as not Passed.